**How many Managed Agents sessions can we create per minute?**

*Planning a launch where lots of sessions start at once. Are reads capped at the same rate?*

Create operations are capped at 300 requests per minute (RPM), and reads fall under a higher limit. For the Agents, Sessions and Vaults endpoints of Claude Managed Agents (beta), the limits are:

| Operations | Scope | RPM |
|---|---|---|
| Create | organization | 300 |
| All other | organization | 600 |

Session creation belongs to the first row, along with creating agents and vaults. Retrieving or listing sessions belongs to the second. Both limits apply per organization. Exceeding one returns HTTP 429 with a `rate_limit_error` and a `retry-after` header. Environments endpoints aren't covered by these numbers; they allow 60 RPM.